Elena, a data engineer working through the Agent SDK workshop (anthropics/agent-sdk-workshop), has two wishes. She wants an agent that pings her on-call teammate when something goes wrong, and another that inspects warehouse tables for bad rows. Searching the workshop's tools, she finds nothing that sends a message or runs SQL.

Both wishes appear among the workshop's agent ideas, in the group that needs a new tool beyond the existing library. The Alerting sentry is missing a `send_notification` tool, which would reach Slack or PagerDuty. The Data quality monitor is missing a `run_query` tool, which would run SQL against her warehouse.

Neither tool comes with the library, so Elena has to add `send_notification` before building the first agent and `run_query` before building the second.